The Code Review plugin, listed in the Claude marketplace on claude.com, analyzes a pull request (PR) with five independent reviewer agents. Each agent takes a different angle on the changes. The five angles are CLAUDE.md compliance checking, bug detection, git history context analysis, review of previous PR comments, and code comment verification. The reviewers work in parallel.